On a contractor's last day, an operations manager at a logistics firm runs a script that kicks him out of Claude. Ten minutes later he has logged back in with the same permissions as before.

The script called the Claude API's Sign Out User endpoint, `POST /v1/organizations/users/{user_id}/sign_out`, which is in beta for Claude Enterprise organizations and needs the header `anthropic-beta: admin-user-sign-out-2026-10-08`. That endpoint ends current sessions but does not lock anyone out: a signed-out member keeps their role and can sign in again right away.

To keep the contractor out, the manager has two options. She can remove him from the organization. Or, if the organization uses single sign-on, she can block him in the identity provider, the system that handles the company's logins. The sign-out call alone suits people who are meant to come back.